While trying out an unfamiliar open-source build tool, Hiro watched Claude Code ask him again and again about sites and commands that had been blocked. Several were analytics hosts that he had no intention of allowing, and he wanted a quick way to say no and see the next question.

A keyboard shortcut handles this. Claude Code 2.1.353, released December 18, 2026, added `ctrl+x d`, which denies a blocked site or command and goes on to the next prompt.

When a prompt names a host that he doesn't want, Hiro presses `ctrl+x d`. The site is denied and the next prompt comes up, so one shortcut does both steps. The same keys work when the blocked item is a command. For the package host that the build really needs, he answers the prompt and allows it.